`low`, `medium`, `high`, `xhigh` and `max` are the level strings that the `effort` field accepts on an agent in Claude Managed Agents, a beta feature. The field belongs in the agent's `model` object, beside the model's `id`. A level can be written as a bare string or wrapped in an object with a `type` key, as in `{"type": "high"}`. This `model` value runs the agent on Claude Opus 5.6 at high effort:

```json
{"id": "claude-opus-5-6", "effort": "high"}
```